**Comparison: Safety Monitoring Committee and Data and Safety Monitoring Board**

The clinical trial protocol template in the clinical-trial-protocol skill of Anthropic's anthropics/healthcare repository defines two expert groups in its footnotes. They overlap in the information they consider and differ in makeup and remit.

| | Safety Monitoring Committee (SMC) | Data and Safety Monitoring Board (DSMB) |
|---|---|---|
| What it is | A small group of experts who review data from a particular study | An independent group of experts |
| Independence | At least two members independent of the protocol; generally, independent investigators and biostatisticians should be included | The group is described as independent |
| Whom it advises | Not named in the definition | The funding NIH Institutes or Centers and the study investigators |
| Primary responsibility | Monitoring participant safety | Periodically reviewing and evaluating accumulated data for participant safety, study conduct and progress and, when appropriate, efficacy; recommending whether to continue, modify or terminate the trial |
| What it considers | Study-specific data and background information about the disease, intervention and target population | Study-specific data and background knowledge about the disease, intervention or target population |

Both names appear in the template's abbreviation list, where DSMB is expanded as Data Safety Monitoring Board. That list also covers other oversight roles and bodies: ISM (Independent Safety Monitor), IRB (Institutional Review Board), EC (Ethics Committee) and OHRP (Office for Human Research Protections). The safety terms for events are listed there too, namely AE (Adverse Event), SAE (Serious Adverse Event), UP (Unanticipated Problem) and DRE (Disease-Related Event).